**Message Batches API: still beta? And can finished batches be removed?**

It's out of beta, and there is a delete endpoint. The Message Batches API processes large batches of messages asynchronously, so you submit the work instead of waiting on each response in turn. Its early history on the Claude API went like this:

- October 8, 2024: it launched in beta, processing large batches at 50 percent of the standard API cost.
- December 17, 2024: it became available without a beta header.
- December 19, 2024: Anthropic added a delete endpoint.

A client written during the beta period between October and mid-December 2024 may still send a beta header that batches stopped requiring, and it predates the delete endpoint.